**The Update Agent request body on every platform**

The Update Agent body for Managed Agents (beta) is identical on the direct Claude API, Claude Platform on AWS and Google Cloud (Anthropic managed):

```json
{
  "description": "updated",
  "system": "...",
  "version": 1
}
```

What differs is the URL, the authentication, and how the workspace is named. The optional `version` is the agent's current version; when supplied, the request fails if it does not match the server's.